**Planned to link the workspace first and add the customer's profile later**

*My EFS onboarding plan was: tick **Use this workspace exclusively for one of your customers**, then create the user profile. The checkbox isn't in the Claude Console, and I can't see **Add user profile** either.*

Reverse the order. That checkbox needs at least one user profile to exist, so create the customer's user profile first. If the checkbox is still missing afterward, ask your Anthropic account team.

With **Add user profile** missing from the Console, create the profile with the API.

You may meet a related gap while setting up Enterprise Frontier Safeguards (EFS) for customers: if **Configure** is missing on the **Programs** page, check your access to EFS.